A developer building a visa paperwork assistant wants to teach Claude PDF handling. She assumes she must design a large folder layout before starting.

An Agent Skill can begin as one `SKILL.md` file: YAML frontmatter between `---` lines holds the `name` and `description`, and a markdown body holds the instructions. When the Skill grows, she can bundle more files and mention them by relative path. Claude loads those only when needed.

```markdown
---
name: pdf-processing
description: Extracts text and tables from PDF files, fills forms, and merges documents. Use when working with PDF files or when the user mentions PDFs, forms, or document extraction.
---

## Overview
If you need to fill out a PDF form, read ./forms.md and follow its instructions.
```

In a `pdf/` folder, `./forms.md` refers to `pdf/forms.md`.